A refused credential, a missing credential and an unsuccessful OAuth token refresh share one error type when a Claude Managed Agents (beta) session connects to a Model Context Protocol (MCP) server. Refused means the server turned down what the attached vault (a stored credential collection) supplied. Missing means the server wanted authentication while no configured credential matched it. All three situations show up in a `session.error` event as `mcp_authentication_failed_error`.